**Questions and Answers: Geekbot's Tools for Claude**

*Who is the Geekbot integration meant for?*
Geekbot, an assistant for Slack and Microsoft Teams, names four audiences in its Claude marketplace listing: engineering managers, people/HR managers, team leads and remote teams. The listing offers sample requests for them, including "Run a pulse survey", "Monitor employee engagement", "Collect team blockers" and "Submit my daily update".

*How many tools does the listing name?*
There are 17 tools, each a named operation that Claude can call. Sorted by leading verb, they are:

- **create:** `create_out_of_office`, `create_poll`, `create_standup`
- **delete:** `delete_out_of_office`, `delete_report`
- **edit:** `edit_out_of_office`, `edit_report`
- **get:** `get_current_user`, `get_poll_participation`, `get_poll_results`, `get_standup_participation`
- **list:** `list_out_of_office`, `list_polls`, `list_reports`, `list_standups`, `list_team_members`
- **post:** `post_report`

*Which tools concern polls?*
Four do. A people/HR manager who asks Claude to "Run a pulse survey" is working in the area covered by `create_poll`, `list_polls`, `get_poll_results` and `get_poll_participation`.

*Does it handle out-of-office entries?*
Yes, and they have a tool for each of four actions: `create_out_of_office` to create, `list_out_of_office` to list, `edit_out_of_office` to edit and `delete_out_of_office` to delete.

*Are any tools about people rather than standups, reports, polls or absences?*
Two are named for users and teams: `get_current_user` and `list_team_members`.